Why not let a coding assistant read the repo and produce the tests? The developer of a Claude-powered woodworking cut-list generator tried that, and has spent two evenings asking for "harder ones" after receiving a pile of plain rectangular bookshelves.

Generating inputs from a Claude app's system prompt, tool descriptions, docs and tests is a recognized way to fill an eval (inputs, runner, grader), but it is the last of four sources and the lowest in fidelity. Production logs, bug reports and hand-written examples all come ahead of it. Inputs synthesized with nothing real to anchor on come out simplistic, and steering them afterwards costs more than writing cases would have.

When synthesis is the only route left, it should not start cold. The developer first supplies three to five real examples and a sentence on what makes a case hard.